**A sandbox that would not start on Ubuntu**

Ingrid moved to a fresh Ubuntu workstation and turned on Claude Code's sandbox, but it would not start. She spent an evening searching forums for the cause.

One possible cause is Ubuntu's AppArmor restriction on user namespaces, which can keep bubblewrap from starting the sandbox. Claude Code 2.1.310 (October 23, 2026) improved its Linux diagnostics for this case. When that restriction is what stops bubblewrap, both the `/sandbox` command and the sandbox startup warning name the restriction and say how to lift it. On that version, Ingrid's first step is to read the startup warning or type this inside Claude Code:

```
/sandbox
```

If AppArmor's restriction is the blocker, the message says so and she follows the instructions it gives. The improvement was specific to Linux.